The setup hook of Anthropic's MCP tunnel Helm chart (Claude Platform, research preview) is the only part of the chart that can create a tunnel, and it is used only with programmatic access, meaning authentication through Workload Identity Federation. It creates a tunnel during install when `tunnel.id` is empty. Given a `tnl_...` value, the chart attaches to that existing Claude Console tunnel instead. Manual provisioning has no such choice: it always begins with a tunnel made in the Console, plus that tunnel's token and tunnel domain.

```yaml
tunnel:
  id: ""
```